**Design note: resuming saved Claude Haiku 5.5 conversations in a service with two accounts**

*Background.* A support routing service calls the Claude API through two accounts, A and B, which aren't linked. It saves each conversation, including the `thinking` blocks that Claude Haiku 5.5 returns when it uses adaptive thinking. When a customer writes again, a worker loads the saved conversation and sends it through whichever account that worker is configured to use.

*Problem.* A conversation begun under A can be resumed by a worker that uses B. Claude Haiku 5.5 thinking blocks are usable only in their producing account or one linked to it, so blocks created under A don't work when B sends them.

*Scope.* Only one path in the service is exposed. The restriction concerns applications that save conversations and then replay them under another account. Single-turn classification calls that are never stored aren't affected, and neither are conversations that start and resume under the same account.

*Decision.* Each conversation is replayed through the account that generated its thinking blocks. To make that possible, the service saves the producing account alongside the conversation in its own database and picks the account from that record at resume time. Conversations from A return through A, and those from B return through B.

*Related constraint.* On Claude Haiku 5.5, changing earlier turns invalidates thinking blocks. Because this service sends the blocks back, the resume path also keeps conversations append-only: it adds the new user turn at the end and leaves the saved turns as they were.